# Migration note: when a C# app outgrows the MCP connector

Our .NET reporting app started on the MCP connector, the beta Messages API feature (header `mcp-client-2026-11-21`) that reaches a remote Model Context Protocol (MCP) server without a separate MCP client. The server was available by URL and we only called its tools, which is the case the `mcp_servers` parameter is meant for.

## Before

The server required OAuth. We completed the flow ahead of the API call, refreshed the token as needed, and placed it in `authorization_token` beside `type`, `url` and `name`:

```json
{
  "mcp_servers": [
    {
      "type": "url",
      "url": "https://example-server.modelcontextprotocol.io/sse",
      "name": "authenticated-server",
      "authorization_token": "YOUR_ACCESS_TOKEN_HERE"
    }
  ]
}
```

Each request also carried a matching `mcp_toolset` entry in `tools`. For the details of the OAuth flow, we relied on the Authorization section of the MCP specification.

## What changed

The next release uses the server's prompts and resources too. That moves us to the Anthropic SDK's client-side MCP helpers, the option for prompts, resources, local servers, or more control over the connection with the base SDK. The app now manages the MCP connection itself.

## After

Two packages are added. The helpers are in `Anthropic.Mcp`, and the MCP client comes from the official `ModelContextProtocol` package:

```bash
dotnet add package Anthropic.Mcp
dotnet add package ModelContextProtocol
```

| Need in the app | C# helper |
| --- | --- |
| Tools for `client.Beta.Messages.ToolRunner()` | `BetaMcp.ListToolsAsync(mcpClient)` |
| Prompt messages in Claude API format | `BetaMcp.Messages(messages)` |
| A resource as a content block | `BetaMcp.ResourceToContent(resource)` |
| A resource as a file object to upload | `BetaMcp.ResourceToFile(resource)` |

Our other services that need only tools from a URL-reachable server stay on `mcp_servers`.